# How to review a PR with ultrareview and publish the results from an interactive session

These steps use ultrareview, Claude Code's cloud-based multi-agent code review (research preview, claude.ai sign-in required). Posting needs Claude Code v2.1.227 or later and a pull request on `github.com`. Team and Enterprise plans need v2.1.321 or later for ultrareview itself.

1. **Start the review with the PR number.**

   ```text
   /code-review ultra 1234 --post
   ```

   Don't wrap the reference in a sentence. Text like `check PR 123 again` launches nothing: Claude Code asks you to run the command again with just the PR number to review that PR, or with no PR reference to review your current branch.

2. **Confirm in the launch dialog.** The option that publishes the findings is **Run and post the findings to the PR as me**. The `--post` flag only preselects it, and Claude Code still asks before launching. Without the flag, you can select the option yourself.

3. **Leave the session open.** The post begins when the findings arrive, and your choice to post is held only in this session. If the session ends before the review finishes, nothing is posted, and resuming the conversation afterward doesn't change that.

4. **Read the outcome.** After a successful post, Claude links to the comment. If the same review was posted earlier, Claude points you to the pull request and skips a second post. After a failure, Claude says why, and the findings remain in your terminal so you can add them manually.

Teammates will see a single ordinary comment under your GitHub name, ending in "Generated by Claude Code". It doesn't count as a review or an approval. Branch reviews never post, and their findings stay in the session.